**Q: I've been away from this for a few months and want to catch up. Apart from the new spec itself, what did Anthropic add to Claude for MCP in 2026?**

In its July 28, 2026 announcement, Anthropic said that it had shipped support in Claude that year for new Model Context Protocol (MCP) extensions, alongside features that make MCP easier to build on and deploy. It listed four:

- MCP Apps, which let servers render interactive UI directly in the conversation.
- Enterprise-managed auth, which lets admins provision MCP connectors for their whole organization through their identity provider.
- Observability for developers building connectors, a performance dashboard for connectors published in the directory.
- MCP tunnels (research preview), which connect Claude to MCP servers inside a private network.